**Q: How do I stop people from switching Claude into the mode that ignores permissions? We deploy Claude Desktop on 3P.**

Set `disableBypassPermissionsMode` to `true`. This managed-configuration key of Claude Desktop on 3P (third-party mode) removes the bypass permissions mode from both Code sessions and tasks, so Claude always follows the permission policy. It is a boolean, available since version 1.46388.1.

The key is off by default, so you have to turn it on yourself to get this restriction. It has one further effect: it turns off the "Skip all approvals" mode that the `skipApprovalsEnabled` key allows, in which Claude works in tasks without asking for approval.